**Years ago I started importing `DefaultHttpxClient` from `anthropic`. The name says "Httpx", so I'm guessing it's the old library and needs replacing in 1.x?**

Keep it. In the `anthropic` Python SDK 1.x, `anthropic.DefaultHttpxClient` is unchanged and already based on `httpx2`, the fork of `httpx` that 1.x uses. The same holds for `anthropic.Timeout`, `anthropic.DefaultAsyncHttpxClient` and `anthropic.DefaultAioHttpClient`.

These re-exports are the preferred choice wherever they let a module drop its `httpx` or `httpx2` import entirely:

```python
from anthropic import Anthropic, DefaultHttpxClient, Timeout

client = Anthropic(
    timeout=Timeout(60.0, connect=5.0),
    http_client=DefaultHttpxClient(proxy="http://proxy.example"),
)
```

If you also pass a transport such as `HTTPTransport` into that client, the transport has to come from `httpx2`.